An environment built at `claude.ai/code` is tied to the account of the person who made it, so Claude Tag will never offer it for a Slack channel's sessions. To make one selectable, go to `claude.ai/admin-settings`, open **Cloud environments**, and create it there as organization-shared. Pin it on the scope, such as the channel or workspace, and confirm in a new thread that the session uses it. The reason for this route is that only organization-scoped environments show up in the environment picker.